Projected savings from putting a Claude Code team on subscriptions equal the current monthly cost minus the cost of the recommended tier, or `subscriptionSavings = currentMonthlyCost - recommendedTierCost`. Current cost is the sum of `claude_code.cost.usage` over the last 30 days. Tier cost multiplies active users, the distinct `user.account_uuid` values with `claude_code.session.count > 0`, by a monthly price per user: $20 for Claude Pro (1x capacity), $100 for Claude Max 5x or $200 for Claude Max 20x. These prices and steps come from the pseudocode in Kashyap Coimbatore Murali's Claude Code ROI guide, part of Anthropic's claude-code-monitoring-guide repository.